**Q: I added a couple of plugin marketplaces to Claude Code a while ago and forgot where they came from. How do I find out before I install anything else from them?**

Run this in your shell:

```bash
claude plugin marketplace list
```

For every marketplace you've added, Claude Code prints the source it was added from, for example a GitHub repository or a directory. A marketplace is the catalog Claude Code fetches plugins from, and checking its origin is the first step in reviewing a plugin, since an installed plugin can execute arbitrary code with your user privileges. Note the repository it shows: if the plugin's details pane in `/plugin` has no link to its code, that repository is where you'll find the plugin's directory and read its files.